Hana develops a Windows companion app for a fitness studio's live classes. Whenever an attendee types something during the video session, the app should print it for the instructor. She needs the exact moment a new message lands.

In the Zoom Meeting SDK's `IMeetingChatCtrlEvent` interface, the listener interface for meeting chat, `onChatMsgNotification(IChatMsgInfo* chatMsg, const zchar_t* content)` is called when a new chat message arrives. Both arguments are pointers, and the Windows example in the Zoom plugin for Claude (anthropics/knowledge-work-plugins) checks that both are non-null before reading anything:

```cpp
void MeetingChatEventListener::onChatMsgNotification(
    IChatMsgInfo* chatMsg,
    const zchar_t* content
) {
    if (chatMsg && content) {
        const zchar_t* senderName = chatMsg->GetSenderDisplayName();
        const zchar_t* msgContent = chatMsg->GetContent();
        std::wcout << L"[Chat] " << senderName << L": " << msgContent << std::endl;
    }
}
```

`MeetingChatEventListener` is the example's class derived from that interface.